**Q: Organization marketplace vanished. Which Claude Compliance API event shows the removal?**

Look for `marketplace_deleted` in the Compliance API activity feed. This activity type records that an admin deleted an organization marketplace, and its `marketplace_id` string identifies which marketplace was removed. To list only deletions, pass the type in the `activity_types[]` query parameter:

```
GET /v1/compliance/activities?activity_types[]=marketplace_deleted
```

The activity also has an `actor` field, plus optional `id`, `created_at`, `organization_id` and `organization_uuid` fields. Compare `marketplace_id` against the ID of the marketplace you are missing. Note that `activity_types[]` cannot be combined with `exclude_activity_types[]` in the same request.